A firm reply to an incoming cease-and-desist letter goes through the same pre-delivery gate as any letter drafted in send mode; having been triaged first does not exempt it. When the triage recommendation, confirmed by the user, is "respond firmly", Claude is told to pass the matter to `/ip-legal:cease-desist --send`, with the context already filled in as a response letter, and the send-mode gate runs anew. The instruction comes from the hand-off step of receive mode in the `/ip-legal:cease-desist` skill, in the ip-legal plugin of Anthropic's claude-for-legal repository.